# Troubleshooting: a short Agent SDK task finishes, but its telemetry never arrives

**Symptom.** A Claude Agent SDK script runs one quick `query()` with OpenTelemetry export enabled. The collector shows only some spans, or no metrics at all.

**Cause.** The Agent SDK runs the Claude Code CLI as a child process, and the CLI does the exporting. It does not send each record as it is created. It holds telemetry in a batch and ships it on an interval. The default intervals are 60 seconds for metrics and 5 seconds for traces and logs, so a brief task can end with data still unsent.

That unsent data can disappear in two ways:

1. **Clean exit, slow collector.** The CLI tries to flush what is pending, but a short timeout caps the attempt. Spans can be dropped when the collector is slow to answer.
2. **Killed process.** When your process is killed before the CLI has shut down, whatever remains in the batch buffer is lost.

**Fix.** Lower the export intervals, which narrows both windows. This Python configuration shortens all three so that data reaches the collector while the task is still running:

```python
from claude_agent_sdk import ClaudeAgentOptions

OTEL_ENV = {
    "CLAUDE_CODE_ENABLE_TELEMETRY": "1",
    "CLAUDE_CODE_ENHANCED_TELEMETRY_BETA": "1",
    "OTEL_TRACES_EXPORTER": "otlp",
    "OTEL_METRICS_EXPORTER": "otlp",
    "OTEL_LOGS_EXPORTER": "otlp",
    "OTEL_EXPORTER_OTLP_PROTOCOL": "http/protobuf",
    "OTEL_EXPORTER_OTLP_ENDPOINT": "https://collector.example.com:4318",
    "OTEL_METRIC_EXPORT_INTERVAL": "1000",
    "OTEL_LOGS_EXPORT_INTERVAL": "1000",
    "OTEL_TRACES_EXPORT_INTERVAL": "1000",
}

options = ClaudeAgentOptions(env=OTEL_ENV)
```

Watch the spelling: the metrics interval variable uses the singular `METRIC`, while `LOGS` and `TRACES` are plural. Traces are in beta and need `CLAUDE_CODE_ENHANCED_TELEMETRY_BETA`, whereas metrics and log events work without it. Shorter intervals reduce the loss but do not remove it.